**Our internal form asks people to paste a project link, and we pull the ID from it. For classic projects the tagging call returns `400`. Shouldn't a wrong ID be a `404`?**

Not in this case. The Claude Admin API for project tags (beta) returns `404` when it can't find a project or tag key, but an ID that lacks a prefix that the endpoint expects gets a `400` error. The ID in a classic project's URL is such an ID, so extracting it from a pasted link won't work. This `400` comes with no error code, so there is no `error_code` value to branch on. Change the form so that it supplies an ID with the prefix that the endpoint expects.